**A PowerPoint chart that hasn't updated yet**

Suppose you ask Claude to update a PowerPoint chart with the latest figures from Excel, and the slide still looks the same. The first step is to wait until the action Claude is performing is complete, and only then look at the presentation again. Claude handles open files one after another when working across Microsoft 365 apps through the Claude for M365 add-ins. That paid-plan feature is unsupported through Amazon Bedrock, Google Cloud Vertex AI, Microsoft Foundry, or an LLM gateway.